Two managed-agent sessions can be attached to one memory store at the same time, and their writes need to coexist. In the claude-quickstarts docker-memory demo, edits to separate files from those sessions combine without trouble. A contest over a single file ends with the losing upload discarded rather than the file being damaged. What makes this possible is that the Python SDK's `EnvironmentWorker` sends each upload with a `content_sha256` precondition.